**How to start a redraft with `/policy-redraft` in the regulatory-legal plugin**

These steps cover the opening of a run of `/policy-redraft`, a skill in the regulatory-legal plugin of Anthropic's anthropics/claude-for-legal repository that proposes marked-up policy changes.

1. **Invoke the skill.** Its argument is `[GAP-ID or gap description]`. It is also meant to be used when you say "redraft the policy", "draft the policy fix" or "mark up the policy", or when gap-surfacer, the step that finds gaps, hands one off for drafting.

2. **Let Claude load the configuration.** The skill begins with `~/.claude/plugins/config/claude-for-legal/regulatory-legal/CLAUDE.md`, which holds the policy library index and practice profile. Three inputs are then required: the gap, the current approved policy text and the rule text. Claude is told to ask for a missing input and not to infer it.

3. **Supply the gap in one of three forms.** Give a `GAP-ID`, whose entry is loaded from `~/.claude/plugins/config/claude-for-legal/regulatory-legal/gap-tracker.yaml` or the matter-level equivalent. Alternatively, describe the gap in your message so that the requirement, regulation and affected policy can be captured, or paste a diff summary from `/regulatory-legal:policy-diff`.

4. **Supply the policy text.** For a file path, expect this question: "Is this the approved version of the policy, and is it the latest? A redraft against an outdated policy creates divergence." Your answer goes into the reviewer note. Pasted text is trusted, but the note flags that it was assumed to be the current approved version. With neither, Claude is to ask for one and not guess from the gap tracker or web search.

5. **Watch for the status banner.** Claude checks that the rule is current with the policy-diff rule-status check. If it cannot verify this, the skill has it emit the `⚠️ RULE STATUS UNVERIFIED` banner.